**Q: If I ask Claude to make me a Skill, what do I get back? Just a long prompt to paste into chats?**

Claude produces a complete skill structure, not a block of text for pasting. The centerpiece is a main instruction file named SKILL.md, which defines when and how the Skill activates. Alongside it come supporting reference files for Claude to consult while it works. A design skill, for instance, might have a checklist of questions and a catalog of visual techniques. Once you add the result to your Claude Skills library, it is immediately usable. Creating and using Skills requires code execution and file creation to be on in Settings > Capabilities > Skills.